Claude Console and Claude Enterprise organizations share one Admin API under `https://api.anthropic.com/v1/organizations/`, but each type reaches a different subset of it. Member and invite endpoints serve both, while groups belong to Claude Enterprise (claude.ai) alone. An Enterprise administrator who wants to automate groups uses an Enterprise Admin API key carrying `write:rbac_groups` for creating, renaming, deleting and changing membership, and `read:rbac_groups` (or the read-only `read:org_audit`) for lookups. Those requests go to `/v1/organizations/rbac_groups` and its `/members` subpaths.